A banking-operations copilot on `claude-opus-5-6` exposes a homemade `find_tools` tool that searches several hundred internal actions and hands matching ones to Claude. The search index is sometimes sluggish, so a developer proposes replying "searching" at once and delivering the matches afterward, as the copilot already does for its long reconciliation jobs.

Reconciliation uses async tools on the Messages API: a running result (`status: "running"`) first, the outcome later. The search can't follow that pattern. As a custom tool search, it returns `tool_reference` blocks, and a call whose result has those blocks can't be async.

The application lets the search finish and then answers the call with one final result, meaning a `tool_result` without the running status. That result holds only the `tool_reference` blocks, so an explanatory note about the matches doesn't belong in it. The reconciliation tool stays async.